**Worked example: does an advisor pay for itself?**

In an advisor pairing on Claude Platform, an executor model carries out a task and consults a second model, the advisor, along the way. Good advice might reduce what the executor spends. Two pairings from Anthropic's internal agentic-coding benchmark show how much of the advisor's bill that reduction covered. Advisor calls in these runs used no prompt cache and were priced from recorded tokens at list prices, while the executor's requests were priced as cache reads for the prior prompt and 5-minute cache writes for new tokens.

*Case 1: Claude Opus 5 executor, Claude Fable 5.1 advisor (August 2026).* The executor spent $1.26 USD less per attempt than Claude Opus 5 alone at its default effort. Consultations, about two per attempt, cost $2.47 USD. Dividing $1.26 by $2.47 shows that the saving paid for about half of the advice. At $6.21 USD per attempt, this was the most accurate configuration measured at the time.

*Case 2: Claude Opus 5.5 executor at `high`, Claude Fable 5.1 advisor.* The executor spent $1.36 USD per attempt, against $1.38 USD for Claude Opus 5.5 alone at `high`. The advice thus saved almost nothing on the executor side, and the consultations cost $1.55 USD. This executor asked for 1.39 consultations per attempt and received 1.35. The pairing scored 90.1% at $2.92 USD per attempt, which is 3.5 points above Claude Opus 5.5 alone at its default `medium` for about 3.5 times the price.

In the first case the executor's saving offset part of the advisor's cost. In the second, nearly all of the consultation cost was additional spend.